Tuning effort is invisible when an eval's score does not depend on the part being tuned. The telltale sign is a score that stays nearly the same with that part switched off. Before choosing an eval for hill-climbing a Claude-powered app, which means repeatedly changing it and re-measuring, a developer can look for this sign directly: disable the mechanism, re-run the eval, and see how far the score falls.